"Do we have to migrate before the summer reading program starts?" asks the manager of a public library's book recommendation bot. The bot looks up new releases online through the Claude API, and its search tool has the type `web_search_20250305`.

That is the previous version of the web search tool, and it is still available. What it lacks is dynamic filtering, where Claude writes and executes code to filter search results before they reach the context window, improving accuracy and token efficiency. Dynamic filtering is supported by `web_search_20260209` and later versions, on Claude 4.6 and later models including Fable and Mythos.

The library can keep the older version and go without filtering. To gain it, the developer uses a supported model and declares a newer type:

```json
{ "type": "web_search_20260318", "name": "web_search" }
```